**One element per flag: adding a second tool in `ant`**

Adding a custom documentation-search tool next to the agent toolset takes one more flag on the command line. The `ant` CLI for the Claude API assembles arrays by appending an element each time a repeatable flag occurs, which is how both `--tool` and `--event` operate. With the beta command for creating agents, that looks like this:

```bash
ant beta:agents create --name "Research Agent" --model '{id: claude-opus-5-6}' \
  --tool '{type: agent_toolset_20260401}' \
  --tool '{type: custom, name: search_docs, description: Search the documentation, input_schema: {type: object, properties: {query: {type: string}}}}'
```